Guests at a hotel group ask an in-room tablet about checkout times, the pool, and pet rules. A list of IDs wouldn't help them, because they need a readable answer. The developer has noticed that the Claude-based assistant sometimes adds general travel advice that isn't in the guest handbook, and the offering is meant to be non-promptable, with limits enforced by the product.

Claude Platform's output guardrail for products that reply in sentences is to use sources you control. It has two steps. First, have Claude answer only from the hotel's own content, such as the handbook. Second, check each reply against that content with citations before the tablet displays it.

One restriction shapes the request design: citations can't be combined with structured outputs in one request, so the request that produces the cited answer can't also use structured outputs.